**How do I get Claude's between-step notes to show up in a Messages API response? Python SDK.**

Two things are required: `thinking.display` set to `"updates"`, and the beta header `thinking-display-updates-2026-08-18` on each request. The feature is called progress updates, and it's in beta on select models, Claude Opus 5.5 being one.

```python
response = client.beta.messages.create(
    model="claude-opus-5-5",
    max_tokens=16000,
    thinking={"type": "adaptive", "display": "updates"},
    betas=["thinking-display-updates-2026-08-18"],
    tools=tools,
    messages=messages,
)
```

Here `client` is `anthropic.Anthropic()`, while `tools` and `messages` hold your tool definitions and conversation. Each note arrives in its own thinking block, so display any block whose type is `"thinking"` and whose `thinking` text isn't empty.